Per-request workspace selection lets one workload serve both customers eligible for zero data retention (ZDR) and customers who aren't. The workload looks up the company's eligibility results and picks the workspace accordingly. On the Claude API, it needs a credential for every workspace it uses, for example a service account's federated token. On Claude Platform on AWS and Claude Models on Google Cloud (Anthropic managed), each request names its workspace. Some resources are scoped to a workspace, so those in the old workspace become unreachable when a workload changes workspaces.